**Google Cloud Vertex AI and Amazon Bedrock: enforcement by account age**

Google Cloud Vertex AI and Amazon Bedrock decide by first use whether a failed preserved-thinking check, meaning a replayed `thinking` block that no longer matches its conversation, returns a 400. The rule covers Claude Fable 5.1, Claude Opus 5.5, Claude Sonnet 5.5 and Claude Haiku 5.5 when `prefix_mismatch_behavior` is unset. Accounts and projects that first used Claude on the platform on or after August 31, 2026 get the 400. Those with earlier first use might get it or might not.